If a request for a session from a user's machine fails in the Claude Compliance API, the status code separates a badly formed ID from an unmatched one. 400 Bad Request comes back when the value is not a well-formed `clls_` identifier. A well-formed ID with no readable local session behind it gets 404 and the message `Local session not found.` This holds for `GET /v1/compliance/apps/sessions/local/{session_id}` and equally for `GET /v1/compliance/apps/sessions/local/{session_id}/messages`.